The `id` of a `tool_use` block, which is Claude's call to a tool in a Messages API response, is the value that the result has to quote. It is repeated as `tool_use_id` in the `tool_result` block that carries the tool's output. The response has its own top-level `id` too, such as `msg_014p7gG3wDgGV9EUtLvnow3U`, and that one is not the link.

```json
{
  "type": "tool_result",
  "tool_use_id": "toolu_01T1x1fJ34qAmk2tNTrN7Up6",
  "content": "Morning fog, then sun. High of 64°F, wind 15 mph."
}
```